Provisioned users in Claude for Government who belong to no mapped directory group can lose their place on a seat tier (their named level of model access and usage limits) after an owner maps some group to it. They can be shifted to a different tier at a reconciliation, unless their tier carries the **New members start here** mark, in which case they remain. This side effect comes from mapping a group to a tier with a seat limit.